To analyze chromatin accessibility from scATAC-seq data, the model selection guide in the scvi-tools skill of Anthropic's Bio-Research plugin directs the user to PeakVI. Where RNA and ATAC are measured together as multiome data and the two modalities need joint analysis, it points to MultiVI. For protein denoising and multi-modal integration on CITE-seq data (RNA plus protein), the model that the guide names is totalVI.